**Q: I saw something called Video Game Studio on claude.com. What is it, and what do I actually end up with?**

Video Game Studio is a plugin listed in the Claude marketplace on claude.com. Its listing describes the idea in one line: "Tell Claude your game idea and play it minutes later: a finished browser game with levels, sound and a real ending." You supply the concept, and according to that description the result is a game that runs in a web browser, is ready within minutes, and has three specific things: levels, sound and an ending. Those promises about speed and completeness are the listing's own claims. The marketplace page for Video Game Studio also has an "Add to Claude" link, which opens in a new tab.